**I'm building an internal tracker for when the Claude models we use get phased out. Should a row be a model family, a generation, or something finer?**

Make it one row per model ID. Deprecation and retirement are scheduled at that level: every Claude model ID has a distinct schedule of its own.

The ID's format makes no difference. A dated ID from before the Claude 4.6 generation, like `claude-haiku-4-5-20251001`, has its own schedule, and so does a dateless ID from the 4.6 generation or later, like `claude-sonnet-4-6`.

Grouping by family or generation would hide this. `claude-opus-4-7` and `claude-opus-4-8` are both Opus models, and `claude-opus-4-6` and `claude-sonnet-4-6` share a version number, yet each of them needs a separate entry.